**Q: I listed what's attached to my Claude Managed Agents session in Java, but I can't work out how to get from the response to the repo's ID. How do I unwrap it?**

The response from `client.beta().sessions().resources().list(session.id())` keeps the session's resources under `.data()`. Pick an entry, call `.asGitHubRepository()` to treat it as a GitHub repository, and `.id()` on the result gives you the resource ID:

```java
var listed = client.beta().sessions().resources().list(session.id());
var entry = listed.data().get(0);
var repoResourceId = entry.asGitHubRepository().id();
System.out.println(repoResourceId);
```

That ID is what you pass as the first argument to `client.beta().sessions().resources().update(...)` when rotating the repository's authorization token. These methods are part of the beta API surface in the Anthropic Java SDK.